The Zoho Books plugin for Claude answers questions from a user's accounting data. According to its Claude marketplace listing, once Zoho Books is connected the user can ask about five kinds of records: invoices, customer payments, expenses, quotes and orders. Questions can cover any period, and figures from different periods can be compared. The listing names this feature "Get answers from your data".